**Q: For tax-loss harvesting in TRES Finance I want the strategy that sells my cheapest lots first, right?**

A: That is the wrong one. Disposing of the lowest-cost lots first is what the MAX_GAINS strategy does, and it maximizes realized gains. The strategy that the tres-cost-basis skill in the TRES Finance plugin calls useful for tax-loss harvesting is MAX_LOSSES, which disposes of the highest-cost lots first and so maximizes realized losses. A third specialized option is FIFO_IMPAIRMENT. It is FIFO (first-in, first-out) with impairment accounting support, intended for organizations that use impairment write-downs. All three are among the six cost basis strategies in TRES Finance, together with plain FIFO, LIFO and AVG.